Kenji, a test engineer, wrote a check that compares an agent's storage folder address with the one his team expects. The check fails although the two look alike, and the returned value still contains a placeholder in curly braces.

Two rules of the public-beta Anthropic Terraform provider explain this. In the `anthropic_beta_bedrock_agent` data source, which reads a Managed Agents agent on Amazon Bedrock, `skills.s3_mount.s3_uri` is the S3 folder behind a mounted folder of skills. First, it comes back with exactly one trailing `/`, so an expected value lacking the slash does not match. Second, `{session_id}` in the address is returned as written, with no identifier filled in. Kenji fixes the check by ending his expected string with a single `/` and by keeping the literal text `{session_id}` where it appears. The field is read-only, so the comparison is what he changes.